`ListenersManager` is a TypeScript class in the email-agent demo of Anthropic's claude-agent-sdk-demos repository, defined in `ccsdk/listeners-manager.ts`. It has three jobs: loading listener scripts (event-driven files that react to things like incoming email), building the context object that each listener receives, and running listener handlers when events occur. Two private fields set where scripts come from and how they are stored:

```typescript
private listenersDir = join(process.cwd(), "agent/custom_scripts/listeners");
private listeners: Map<string, ListenerModule> = new Map();
```

The `Map` key is each listener's `id`.